`SDKBackgroundTasksChangedMessage` is emitted by the TypeScript Agent SDK each time the set of live background tasks changes. It has `type: "system"` and `subtype: "background_tasks_changed"`, and it requires Claude Code v2.1.203 or later. The triggers are a task starting, completing or being killed, a foreground agent being backgrounded, and a change to a task's `description`, `ambient` or `parent_task_id` field.

```typescript
if (message.type === "system" && message.subtype === "background_tasks_changed") {
  console.log(`${message.tasks.length} live background tasks`);
}
```